**Q: Some leftover entries in my post-fix `drop_block` run aren't `prefix_binding_mismatch`. They come from conversations that changed models. Did Arm 3 miss its goal?**

No, those entries sit outside the goal. Preserved thinking on the Claude API involves two checks. The prefix check compares the conversation you sent with the record in each `thinking` block's `signature`. A separate model check decides whether the current model can read the block at all, which matters when you switch models mid-conversation.

Arm 3 of the three-arm protocol, the fixed harness run with `drop_block`, aims for no `prefix_binding_mismatch` entries on the test slice. Model-check entries get their own count. Arm 3 still needs an eval score within noise of Arm 1's baseline.